After the stack is gone, why can the owner of an Enterprise Frontier Safeguards (EFS) S3 bucket still not clear it out? The bucket policy outlives the stack: in Anthropic's CloudFormation template, `RetentionBucketPolicy` is declared with `DeletionPolicy: RetainExceptOnCreate` and `UpdateReplacePolicy: Retain`. That surviving policy keeps denying `s3:DeleteObjectVersion` under `slab/` and `safeguards-data/slab/` to all principals, so slab versions cannot be permanently deleted by request. The first step in emptying the bucket is to remove the statement responsible, `NobodyHardDeletesSlabVersions`.